`inference.model_fallback` is a setting in a self-hosted Claude Managed Agents server's settings file. It matters when model calls go through a gateway named in the `ANTHROPIC_BASE_URL` environment variable, because that gateway might reject the server-side fallback field or header. If every turn fails for that reason, set the value to `false` and restart your servers:

```yaml
inference:
  model_fallback: false
```